**Total beginner with MCP here. Before I write any PHP, could you give me a checklist of what has to be in place for a Claude Managed Agents agent to use an MCP server?**

Three pieces, split between the agent and the session:

1. **A server declaration.** The `mcpServers:` argument of `$client->beta->agents->create()` lists the server's name and URL, with no auth.
2. **An MCP toolset.** The agent's `tools:` array includes `BetaManagedAgentsMCPToolsetParams::with(mcpServerName: ...)`, naming that declared server.
3. **A vault.** This is the object that stores credentials for the server's URL. It is attached per session through `vaultIDs:` on `$client->beta->sessions->create()`.

So the agent says which server exists and exposes its tools, and the session supplies the login. These typed `::with()` forms assume PHP SDK 1.0.0 or later; earlier versions require a `type:` argument on most `::with()` calls.